Kwame's company routes Claude Code to a model under an in-house name that includes the word "sonnet" but isn't a name Claude Code recognizes. He wants to know which set of built-in instructions that model receives, and how to get the complete set if he prefers it.

Those instructions are the system prompt, and Claude Code has a shorter one and a full one. Since Claude Code 2.1.330, unrecognized model names containing "sonnet" or "haiku" use the shorter system prompt, the same as other unrecognized names.

To give every model the full system prompt, Kwame sets an environment variable before starting:

```bash
CLAUDE_CODE_SIMPLE_SYSTEM_PROMPT=0 claude
```